**Worked example: sorting an operator's questions about a Claude Enterprise MCP tunnel**

An engineer deploys the tunnel stack, the software that runs on her side of an MCP tunnel in Claude Enterprise, to Kubernetes with Helm. Three questions come up during the rollout, and each belongs to a different reference topic.

The network team asks first: what does this deployment need from the network? She answers from the Network requirements page, whose scope is hostnames, ports, and forward proxy settings.

Her second question is her own. She wants to see what she can adjust in the deployment, so she opens the Configuration page. The stack is configured through proxy settings and chart values, and that page describes the two. The proxy is the part of the stack that connects to her MCP servers. It accepts only addresses in an allowed range and logs `IP validation failed` for any other. The default covers the RFC 1918 private ranges, and she can allow another range if one of her servers sits outside them.

The last question arrives after setup has run, when a colleague notices that a domain was entered incorrectly. Setup has already stored that value, but it can be corrected. The page titled Wrong domain or ID explains how, and it applies equally when the mistaken value is an ID.